Anthropic's multi-tenant connector app for the remote Microsoft 365 connector in Claude Desktop on 3P needs one consent per organization, given by a tenant administrator. The administrator replaces `YOUR_TENANT_ID` with the Directory (tenant) ID from **Entra admin center → Overview** and opens this URL:

```text
https://login.microsoftonline.com/YOUR_TENANT_ID/adminconsent?client_id=07c030f6-5743-41b7-ba00-0a6e85f37c17
```

Consent creates a service principal in the tenant, and no secret is exchanged. Accepting approves every listed permission, write permissions included, for all users in the tenant. FedRAMP and GovCloud deployments use a different connector app ID, which comes from the Anthropic representative.